Three receptionists at a veterinary clinic take turns at one front-desk computer with a single browser profile. One of them, Keiko, wants Claude to forget how she writes, and wonders whether her colleagues will be affected.

They will be, in part. When Keiko selects "Delete what Claude has learned about my writing" under "Writing style" in the Claude for Outlook settings, data stored under another user's key stays, so what was saved under her colleagues' own keys survives.

Two fields are not separated by user, though. The Writing style field and the Instructions field are shared by everyone on that browser profile, and both are changed for all of them. Data stored while the add-in had no per-user key is deleted as well, because it may be Keiko's. She may want to warn the others before selecting the button.